**Pairing an MCP toolset with its server in Python**

Linking Linear's MCP server to a session takes two entries that share a name: a `url` server entry named `"linear"` and an `mcp_toolset` whose `mcp_server_name` repeats it. The example also lists `agent_toolset_20260401`, because entries left out of a submitted array are dropped. For an `idle` Claude Managed Agents (beta) session without an open workflow run, the Python SDK applies both arrays through `client.beta.sessions.update`.

```python
servers = [{"type": "url", "name": "linear", "url": "https://mcp.linear.app/sse"}]
tools = [
    {"type": "agent_toolset_20260401"},
    {"type": "mcp_toolset", "mcp_server_name": "linear"},
]

client.beta.sessions.update(
    session.id,
    agent={"tools": tools, "mcp_servers": servers},
)
```